`tunnel_domain` is the value to read in a proxy log line that says `refused inner TLS handshake` on a Claude Enterprise MCP tunnel. Compare it with the domain on the tunnel's page, which an Owner opens from **Organization settings > Tunnels** in claude.ai. If the two values differ, follow the procedure to correct the wrong tunnel domain or ID.